`temperature`, `top_p`, and `top_k` are sampling parameters in the Claude API. Requests to Claude Fable 5.2 (`claude-fable-5-2`) should omit all three. The reason is that certain values of these parameters return a 400 error on this model, and a request that leaves the fields out entirely doesn't send any of those values.